`invention-intake`, the skill that screens invention disclosures in Anthropic's ip-legal plugin (repository anthropics/claude-for-legal), begins by reading the practice profile at `~/.claude/plugins/config/claude-for-legal/ip-legal/CLAUDE.md`. If that file contains `[PLACEHOLDER]`, the skill stops and directs the user to `/ip-legal:cold-start-interview`, the interview that writes the profile. If the profile describes a trademark-only or copyright-only practice with no patent practice, the skill says that it is the wrong tool and routes the user elsewhere.